**The reduced-wildcard host list for Claude Desktop**

Claude Desktop has an alternative firewall allowlist that names individual Anthropic hosts in place of broad entries such as `*.anthropic.com` and `*.claude.ai`. An administrator can allow it instead of the wildcard list:

```text
anthropic.com
api.anthropic.com
s-cdn.anthropic.com
assets-proxy.anthropic.com
claude.ai
a.claude.ai
assets.claude.ai
downloads.claude.ai
*.livepreview.claude.ai
claude.com
platform.claude.com
sso.claude.com
*.livepreview.claude.app
*.claudeusercontent.com
*.claudemcpcontent.com
```

Four entries are still wildcards, because certain subdomains are generated dynamically and can't be listed by name. The third-party hosts for hCaptcha and Cloudflare browser checks remain necessary with this list.